A podcast network's agent uploads episodes through hosting dashboards in a browser. It runs on Amazon Bedrock with Claude Opus 5.5, and the team would like to try Claude Opus 5.6 without leaving AWS.

The agent is built on the browser toolset in the Python SDK. The browser and computer use SDK toolsets are in beta, and the two AWS routes list different models for them. Claude Opus 5.6, Claude Sonnet 5.6 and Claude Fable 5.2 are listed for Claude Platform on AWS through the Messages API. None of the three is listed for Amazon Bedrock.

So the trial belongs on Claude Platform on AWS. Claude Opus 5.5 is listed there too, which lets the team compare both versions on one platform. The trade runs the other way for Mythos: Bedrock lists Claude Mythos 5.1 and 5, and Claude Platform on AWS does not.